**Besides storage, what else changes when I click Save on Enterprise Frontier Safeguards?** *I'd like no surprises. Claude Platform on AWS.*

Two oversight settings change for that workspace. Access Transparency, which records Anthropic personnel access to covered data, turns on unless it's already on. You can't turn it off afterward.

Anthropic Human Review goes the other way: the Claude Console turns it off, and it's always off under Enterprise Frontier Safeguards (EFS, in beta). Once that change takes effect, the small, specialized team at Anthropic no longer reviews the workspace's new prompts and responses. Reviewing Safety Cases, which Anthropic sends to the bucket selected under **Safety Case and Transcript storage**, is your team's job from then on.